Before writing any rules, a backend developer at a regional water utility lists what her server would need in order to judge a claude.ai upload: who attached it, from which app, and what kind of file it is.

With file checks, in beta for Claude Enterprise organizations, Anthropic sends that information to the organization's AI security server in a request called a file frame. It holds:

- the file's metadata and sensitivity labels
- the member's ID, email address and group names, each when available
- the app that the member used
- the conversation ID, if the app sends one
- the file's content, only when **Send file content** is on

Her handler should cope with missing member details and a missing conversation ID. Rules that depend on what is inside the file require **Send file content** to be on.